Marta's team tags its traffic with a project code so the company's LLM gateway can sort requests by client project. One colleague also tried to slip a personal key in alongside the tag and reports that the key never arrives.

Claude Code supports extra headers through the `ANTHROPIC_CUSTOM_HEADERS` environment variable. Headers that developers set there appear on Claude Code's API requests in addition to the standard ones, so the project tag reaches the gateway.

The exception concerns credentials. With company sign-in, Claude Code drops a custom `Authorization` or `x-api-key` header. Marta's team uses company sign-in, which explains the missing key: in that mode, `Authorization` carries the sign-in's token. The team can keep `ANTHROPIC_CUSTOM_HEADERS` for the project tag, and the gateway should expect the company sign-in token rather than a credential supplied as a custom header.